When several customer payments or several expenses need entering, they do not have to be recorded one by one: a single chat message to Claude can cover the batch. For payments, the claim made in the Claude marketplace listing is that Claude matches each to the correct invoice when recording it. The listing in question belongs to the Zoho Books plugin, which links Claude with a user's Zoho Books data.